Claude, Anthropic's AI assistant, might not have been trained on the most up-to-date information in some subject areas. As a result, it may get confused when a user prompts it about current events. Anthropic gives this as one example of "hallucinating," the term for the incorrect or misleading responses that Claude occasionally produces because of current limitations in frontier Generative AI models.